Two different tool configurations can lead Claude Managed Agents to hand a permission decision to the client. A developer can demand confirmation outright by setting a tool's `permission_policy` to `{ type: 'always_ask' }`. Alternatively, a tool may use `{ type: 'auto' }`, where the server evaluates the call; if it reaches no determination, the client may be asked as well. When either route puts the decision in the client's hands, the call has evaluated to `ask`.